**Code review: a comment filter on the Anthropic Python SDK**

A teammate submitted this draft, meant to follow the Claude Cookbook recipe "Building a moderation filter with Claude" (published March 3, 2024). `client` is an `Anthropic()` instance.

```python
prompt = guidelines + "\n" + user_text
response = client.messages.create(
    model="claude-haiku-5-5",
    max_tokens=1024,
    messages=[{"role": "user", "content": prompt}],
)
label = response.content[0].text
```

**The prompt has no frame.** The recipe's template begins by casting Claude as a content moderation expert, lists a BLOCK CATEGORY and an ALLOW CATEGORY, and wraps the submission in `<user_text>` tags. The draft runs rules and comment together.

**No output format is requested.** The recipe ends its prompt with an instruction to classify the text as ALLOW or BLOCK and to return nothing else. With it, the response should be one of those two words.

**The effort setting is missing.** The recipe passes `output_config={"effort": "low"}` alongside `max_tokens=1024`.

**The first block is assumed to be the answer.** A response may begin with a thinking block, so the recipe picks blocks by type and strips the joined text.

Suggested revision, where `guidelines` holds the two category lists:

```python
prompt_template = """
You are a content moderation expert tasked with categorizing user-generated text based on the following guidelines:
{guidelines}
Here is the user-generated text to categorize:
<user_text>{user_text}</user_text>
Based on the guidelines above, classify this text as either ALLOW or BLOCK. Return nothing else.
"""
prompt = prompt_template.format(user_text=user_text, guidelines=guidelines)
response = client.messages.create(
    model="claude-haiku-5-5",
    max_tokens=1024,
    output_config={"effort": "low"},
    messages=[{"role": "user", "content": prompt}],
)
label = "".join(block.text for block in response.content if block.type == "text").strip()
```

The recipe wraps these lines in a function named `moderate_text(user_text, guidelines)`.